**The `API policy` pull request workflow**

`API policy` is the workflow in Claude Academy's example that backs a Claude Code `Edit|Write` policy hook. It triggers on pull requests, checks out the code and runs the hook's policy script over all the endpoint files. Its job, `check-endpoints`, is made a required check in branch protection. The workflow exists because the hook does not fire when a shell command rewrites a file.

```yaml
name: API policy
on: pull_request
jobs:
  check-endpoints:          # a required check in branch protection
    runs-on: ubuntu-latest
    steps:
      - uses: actions/checkout@v4
      - run: scripts/check-endpoints.sh claims-api/routes/*.py
```